**Would granting more IAM roles clear an "Access blocked" page? A colleague sees it when opening the Claude Console for Claude Models on Google Cloud (Anthropic managed).**

The fix for that page lies with a Google administrator. Google treats the Claude Console of Claude Models on Google Cloud (Anthropic managed) as a third-party app, and an "Access blocked" page with an error code such as `access_not_configured` or `admin_policy_enforced` means Google is blocking that app. Your colleague can't use the Claude Console until your Google Workspace or Cloud Identity administrator allows it in the Google Admin console. Have them read the page closely, since it can carry a message from the administrator or offer a way to request access.